**Porting our streaming agent from Python to TypeScript. What replaces `except ValueError`?**

In the Python Claude SDK, tool-input JSON that can't be parsed at all (possible with `eager_input_streaming` on) raises `ValueError` from the stream iterator, so the guard goes around the whole block:

```python
try:
    with client.messages.stream(...) as stream:
        message = stream.get_final_message()
except ValueError:
    ...
```

TypeScript builds the input when `content_block_stop` arrives, and the error rejects whatever you're awaiting at that moment. If you iterate events, that's the `for await (const event of stream)` loop. Otherwise it's `await stream.finalMessage()`. Put the iteration and the final read inside one try block so both paths are covered. Catch only this parse error, and let typed API errors such as `RateLimitError` propagate.